**When does Claude find out that I ended an async call?**

*I have two cases on the Claude Messages API: the user closes the whole session, or the user cancels one job and keeps chatting. Same handling?*

Both cases use a `failed` `tool_result`, and only the timing differs.

If you've stopped work on the whole conversation, store the `failed` result in `messages` and send nothing. It takes effect the next time you send that conversation.

If the conversation continues and only one call is ending, include the `failed` result in your next request.

Check the last response in either case: when it has a server tool call or an MCP connector call with no result, separate rules for server tools apply. You also need to stop the job itself in your own code, since the result doesn't do that.